`max_idle` (TypeScript: `maxIdleMs`; Go: `MaxIdle`) is an option of `EnvironmentWorker`, the SDK helper that serves self-hosted Claude Managed Agents sessions (beta). It sets how long the worker waits on an idle session before finishing with it, 60 seconds by default. Idle time with a `requires_action` stop reason is not counted. A 5-minute wait is `300` in Python, `300_000` in TypeScript and `anthropic.Ptr(5 * time.Minute)` in Go. The limit is switched off with `None`, `0` and `new(time.Duration)` respectively.

```python
worker = EnvironmentWorker(
    client,
    environment_id=environment_id,
    environment_key=environment_key,
    max_idle=300,
)
```